A developer at a research shop was documenting what each of her team's Claude connectors could call. For the one supplying betting-market data, she needed the exact tool names to put in the internal wiki.

Lukka Prediction Markets Data MCP lists 12 tools. Eleven share the prefix `prediction-markets___`, and one, `x_amz_bedrock_agentcore_search`, does not:

```
prediction-markets___GetExchanges
prediction-markets___GetMarketNews
prediction-markets___GetMarketOverview
prediction-markets___GetMarketRecap
prediction-markets___GetOpenInterest
prediction-markets___GetPMCSstats
prediction-markets___GetPredictionMarketTotalVolume
prediction-markets___GetPredictionMarkets
prediction-markets___GetPredictionMarketsTaxonomy
prediction-markets___GetPriceHistory
prediction-markets___GetSimilarMarkets
x_amz_bedrock_agentcore_search
```

The prefix ends in three underscores, which she copied exactly. PMCS in `GetPMCSstats` is the Prediction Market Classification System that the Lukka connector uses to classify events. She also noted in the wiki that access through Lukka Prediction Markets Data MCP is read-only, and that its data is normalized across several venues, including Kalshi and Polymarket.